# Troubleshooting: Common Snags and the Claude Tool for Each

**Symptom: a workbook shows #REF! or #VALUE!, or has a circular reference.**
Open Claude for Excel, the sidebar that brings Claude into Microsoft Excel. Ask it to trace the error to its source, and it will suggest a fix. If the workbook has many tabs, ask it to explain how the calculation flows between sheets.

**Symptom: you fear that changing an input will break the model.**
Have Claude for Excel make the update. It changes assumptions across a model while preserving formula dependencies, and it keeps proper formula structure when populating a template. It can then build a pivot table or chart of the data.

**Symptom: the information you need is spread across an internal dashboard, a CRM and a niche tool.**
Use Claude in Chrome, an extension that adds Claude as a sidebar in Google Chrome. It holds on to context while you move among tabs and tasks, so it is good at gathering material from such systems.

**Symptom: you keep filling in the same web form, or clicking through one multi-step workflow to test a site.**
Claude in Chrome can see what you are working on and take actions in the browser, so it can automate both jobs. It also summarizes articles and research papers and drafts email responses.

**Symptom: a Word draft came back full of reviewer comments and tracked changes, and someone asks where a claim came from.**
Claude for Word, a sidebar in Microsoft Word, helps resolve comments and tracked changes without leaving the document. It can ground the draft in source material you have connected, so that each claim leads back to its origin.